**Cleaning up uploaded files with the Claude Files API**

A developer tidying up files on Claude Platform first checks which ones exist by sending `GET /v1/files`; that operation is ListFiles. Each unwanted file is then removed with `DELETE /v1/files/{file_id}`, known as DeleteFile. Putting a fresh file in place takes `POST /v1/files`, which is UploadFile. All three belong to the Claude Files API. They need an `anthropic-version` header and an API key, but no beta header, since this API has left beta.